**Updating a Claude Tag Bundle credential uses POST**

*I've wrapped plenty of REST APIs, so I assumed a Claude Tag credential update would be PUT or PATCH. Is it? What's the full set of operations?*

It's a `POST` to the credential's own path. The Claude Tag API (beta, Claude Enterprise only) has five credential requests, each relative to `https://api.anthropic.com/v1/organizations/claude_tag/bundles/{bundle_id}`:

- **Create:** `POST /credentials` responds with the new credential.
- **List:** `GET /credentials` gives the Bundle's credentials as a paginated list.
- **Read:** `GET /credentials/{credential_id}` fetches a single credential.
- **Update:** `POST /credentials/{credential_id}` responds with the changed credential.
- **Delete:** `DELETE /credentials/{credential_id}` removes it and reports its ID in `bundle_credential_id`.

The difference between creating and updating is therefore only whether the path ends in a credential ID.